Picking between an ebook, checklist, template, calculator, swipe file or mini email course as a signup incentive, and then drafting it, is handled by a single skill in the Claude plugin Email List Growth - Automations.app. That skill is ebook-lead-magnet-builder. Beyond selecting and writing the lead magnet, it also plans how people sign up and how the item is delivered.